**Onboarding memo: what to know before you automate the Claude Admin API**

Welcome to the platform team. Part of your work will be scripting our Claude Console organization through the Admin API, and one category of request has its own credential rule.

Anthropic calls these requests *sensitive actions*. Each one can alter who gets in, loosen the organization's protections, or move its data. By default no API key can send them. You use an access token instead, because a token expires quickly and a leaked copy therefore does less damage.

Learn the three families:

1. **People and access** covers who has access.
2. **Storage and encryption** covers where data is stored and how it's protected.
3. **Security and monitoring** covers how the organization is protected or monitored.

The token needs the `org:admin` scope. The single request that differs is the user profile `data_controls` request, which takes `user:developer` or `workspace:developer`.

Most of your tickets will fall in the first family. These paths follow `https://api.anthropic.com/v1/organizations`:

| Task | Organization | Workspace |
| --- | --- | --- |
| Bring someone in | `POST /invites` | `POST /workspaces/{workspace_id}/members` |
| Change a role | `POST /users/{user_id}` | `POST /workspaces/{workspace_id}/members/{user_id}` |
| Remove a member | `DELETE /users/{user_id}` | `DELETE /workspaces/{workspace_id}/members/{user_id}` |

On the paths that end in `{user_id}`, read the method carefully: `POST` edits the role, while `DELETE` takes the member out.

Enabling an API key belongs to the same family, since it also changes who has access. There are two routes, `POST /api_keys/{api_key_id}/enable` and `POST /api_keys/{api_key_id}` with `"status": "active"`. Switching from one to the other doesn't avoid the token, because both are sensitive actions.